**Making the Zoom Video SDK library loadable at runtime on Linux**

A Zoom Video SDK for Linux program can be pointed at the SDK library folder in either of two ways. A developer can set RPATH in CMake:

```cmake
set_target_properties(${PROJECT_NAME} PROPERTIES
    BUILD_RPATH "${CMAKE_SOURCE_DIR}/lib/zoom_video_sdk"
    INSTALL_RPATH "${CMAKE_SOURCE_DIR}/lib/zoom_video_sdk"
)
```

Alternatively, the folder can be added to the `LD_LIBRARY_PATH` environment variable in the shell:

```bash
export LD_LIBRARY_PATH=$LD_LIBRARY_PATH:/path/to/lib/zoom_video_sdk
```

Both options appear in the build-errors guide of the partner-built Zoom plugin for Claude as fixes for the runtime error "libvideosdk.so: cannot open shared object file".